**The Skills API refuses to delete a Skill that still has versions, so my cleanup script can't do real damage. Does that hold after migration?**

No. That refusal, a 400 error while any version exists, belongs to requests that send the `skills-2025-10-02` beta header. Without the header, `DELETE /v1/skills/{skill_id}` removes the Skill together with every one of its versions in a single call.

The SDK namespace doesn't protect you either. After migrating, a delete through `client.skills` or through `client.beta.skills` (C#, Go: `client.Skills` or `client.Beta.Skills`; Java, Rust: `client.skills()` or `client.beta().skills()`; PHP: `$client->skills` or `$client->beta->skills`) takes all versions with it. Review each delete call in your script, and if the beta's error was acting as your safeguard, write your own check to replace it.